**What's inside the Proposal & eSign Proposals plugin? Names, please.**

Six components ship in "Proposal & eSign Proposals - Automations.app", a Claude marketplace plugin made by Automations.app:

- `contracts-and-client-documents`
- `creative-and-digital-proposals`
- `esign-proposals-and-documents`
- `events-and-field-services-proposals`
- `marketing-proposals`
- `pricing-and-proposal-options`

Three of them write proposals for particular kinds of work: creative and digital services, events and field services, and marketing programs. The other three cover surrounding steps. `pricing-and-proposal-options` builds quote tables and commercial options, `contracts-and-client-documents` turns confirmed proposal terms into drafts, and `esign-proposals-and-documents` prepares proposals, contracts and documents for e-sign.